**The Claude Code bug-fixing workflow**

Claude Code's bug-fixing workflow takes an error message through to a fix in three steps. Share the error first:

```text
I'm seeing an error when I run npm test
```

Then ask for fix recommendations:

```text
suggest a few ways to fix the @ts-ignore in user.ts
```

Finally, have Claude apply the fix:

```text
update user.ts to add the null check you suggested
```

The file names and commands are examples to be replaced with the ones in your project.